**Q: We overbought seats on our self-serve Claude Enterprise plan. Since I can add seats whenever I like, I assume I can drop some mid-year too?**

It only works in one direction. On self-serve Claude Enterprise plans, you can add seats at any time, but you can't remove them during the annual term. A reduction in your seat count takes effect only when the plan renews.

If you need an exception, contact Anthropic's Sales team to discuss converting to a sales-assisted plan. Removing members won't achieve the same thing: it frees their seats for other people while the total seat allocation and the bill stay as they are.